**Does the corporate-legal setup interview check its own work at the end?**

It does. The cold-start-interview skill in the corporate-legal plugin of Anthropic's claude-for-legal repository tells Claude to re-read the practice profile, the config file it has just written, before finishing. Three checks follow. Where a section still shows a placeholder because the answer was skipped or vague, Claude asks again. Where an active module has no seed document (an example document from the user, such as a diligence request list), Claude notes the gap and asks the user to provide one when available. Claude also updates the `*Active modules:*` line at the top of the plugin config so that it lists exactly which modules are on.